**Custom system instructions alongside desktop control**

Your own system instructions remain in effect when you give Claude control of a desktop. As with regular tool use, the Claude API takes the `system` parameter you provide and uses it in constructing a combined system prompt. The other part comes from the API itself: text, similar to the tool use system prompt, telling Claude that it can reach a sandboxed computing environment by invoking functions. The API produces this computer use-specific system prompt when the computer use tool is included in the request.